A developer runs a tutoring app where a student first works through a hard physics proof with Claude, then asks a string of quick vocabulary questions. She wants Claude to work less hard on the easy turns, but the session is long and she relies on prompt caching, which reuses the unchanged start of a request.

Per-message effort, a beta feature of the Claude API on select models such as Claude Opus 5.6, fits this case. She adds a system message to the conversation that carries a new effort level, and that level governs later turns. The top-level effort value of the request stays as it was. Because nothing earlier in the request changes, the cached prefix still matches and the prompt cache survives the switch. The request needs the `mid-conversation-output-config-2026-07-01` beta header.